Hugo writes automation scripts for a community radio station and runs them all on Deno. He wants one of them to draft show notes with Claude through AWS Bedrock. The example a friend sent him was written for Node.js and imports from the bare package name, and Hugo wonders what the line should look like in his runtime.

The Anthropic SDK for AWS Bedrock supports Deno v1.28.0 or higher. In Deno, the library is imported with an npm specifier, which is the package name with `npm:` in front of it:

```js
import { AnthropicBedrock } from "npm:@anthropic-ai/bedrock-sdk";
```

The imported name is `AnthropicBedrock`, the same client class as in his friend's Node.js example, and only the string after `from` differs. Hugo checks his Deno version before going further, because releases older than v1.28.0 are outside the supported range for `@anthropic-ai/bedrock-sdk`.